**If I pick up yesterday's conversation in Claude Code, which model does it come back on? And can I force a different one?**

A session you reopen with `claude --resume` or `claude --continue` normally keeps the model it was saved on. To resume on a model you choose, pass `--model` or set the `ANTHROPIC_MODEL` environment variable:

```bash
claude --continue --model opus
```

There are exceptions where the resumed session follows Claude Code's priority order for setting a model instead. They include a saved model that has been retired or is excluded by the `availableModels` allowlist, an alias variable such as `ANTHROPIC_DEFAULT_OPUS_MODEL` being set, providers that use their own deployment IDs such as Amazon Bedrock, and certain sessions where the `model` setting is `haiku` or `opusplan`.